**Odd one: the Claude Console's custom date picker won't let me go past a certain day for a new API key. I thought "custom" meant any date. Is this a bug?**

The likely cause is a maximum expiration policy in your organization. When an organization has one, the Claude Console caps how long a new Developer API key (the secret you send with each request to Claude) can last. The cap applies to custom dates just as it applies to the presets of 3 hours, 1 day, 7 days, and 30 days, so a custom date is no way around it. You can check for a second sign in the same dialog: under such a policy, **Never** isn't offered at all. Pick a date at or below the maximum, and choose carefully, since a key's expiration can't be changed after creation.